**Reference sheet: availability and data handling for Claude's thinking**

Thinking gives Claude room to reason before it writes an answer. This sheet shows which platforms and APIs offer it and how it is treated under data-handling arrangements.

| Platform | APIs with thinking | Models |
| --- | --- | --- |
| Claude API | Messages API, Managed Agents | All |
| Claude Platform on AWS | Messages API, Managed Agents | All |
| Claude Models on Google Cloud (Anthropic managed) | Messages API, Managed Agents | All |
| Amazon Bedrock | Messages API | All |
| Amazon Bedrock (bedrock-runtime) | Messages API | All |
| Claude Models on Google Cloud (Google managed) | Messages API | All |
| Microsoft Foundry | Messages API | All |

The two Google Cloud offerings differ. The Anthropic managed one has thinking in both APIs, while the Google managed one has it listed for the Messages API only.

**Zero data retention (ZDR).** Requests to `/v1/messages` with `thinking` are eligible. Covered Models carry restrictions.

**HIPAA.** The same endpoint with `thinking` is HIPAA eligible, with one exclusion. Thinking titles, which give an application a short status line to show while Claude thinks, fall outside HIPAA eligibility.

**How the exclusion is enforced.** Thinking titles are a beta feature tied to the header `thinking-display-titles-2026-12-01`. If a HIPAA-enabled organization includes that beta header, the request fails with a 400 error. Such an organization can still use thinking itself on `/v1/messages` and leaves the titles header out of its requests.